A `s3:PutObject` request for a transcript under `transcripts/*` has four requirements to meet in a customer-held Amazon S3 bucket for Claude Platform's Enterprise Frontier Safeguards (EFS). The session must be labeled with source identity `anthropic-efs-transcripts`. `s3:x-amz-server-side-encryption` must equal `aws:kms`. The full ARN of the stack's KMS key must be named, which puts all transcripts under that one key. `If-None-Match` must be present, so a name already in use cannot be written over. The CloudFormation template gathers these in one statement:

```yaml
- Sid: TranscriptsWritesNamingTheKey
  Effect: Allow
  Action: s3:PutObject
  Resource: {"Fn::Sub": "${RetentionBucket.Arn}/transcripts/*"}
```